# Help desk briefing: sign-in questions from Claude Desktop on 3P users

Claude Desktop on 3P with Amazon Bedrock supports several authentication approaches, and the correct answer to a user's question depends on which one the administrator deployed. Confirm the approach first.

*"I clicked the button on the welcome screen and was never asked to log in. Did I skip something?"*
Under bearer token authentication, where a shared key sits in the managed profile, that is the whole first launch. The user doesn't re-authenticate until the administrator rotates that key.

*"I signed in with my company account once and haven't been asked since."*
With identity provider sign-in, the first launch shows a sign-in page and the user signs in at the organization's identity provider. The app renews an expired token silently. A new prompt appears if a renewal fails.

*"Can I use my passkey on the Sign in with AWS page?"*
With in-app AWS sign-in, the browser flow runs on the host rather than in the sandbox. It uses security keys or passkeys configured on the device, as well as the user's existing identity-provider session.

*"The app says to install the AWS CLI."*
This user is on a named AWS profile. The app normally runs `aws sso login` for the user, but it can't when it fails to find the AWS CLI and `inferenceBedrockAwsCliPath`, the key holding the absolute path to the `aws` executable, is unset. The app then tells the user to install the CLI and sign in again.